A turn-scoped system message in the Anthropic Python SDK goes through the beta Messages client. Pass the beta name in `betas`, then place a `role: "system"` entry with `clear_at` set to `"next_user_message"` after the user turn. The instruction applies to this reply and stops reaching the model once a later user message is added.

```python
client = anthropic.Anthropic()

response = client.beta.messages.create(
    model="claude-opus-5-6",
    max_tokens=4096,
    messages=[
        {
            "role": "user",
            "content": "Draft a short status update on the database migration for the team channel.",
        },
        {
            "role": "system",
            "clear_at": "next_user_message",
            "content": "The reader is on call: keep this reply under 50 words.",
        },
    ],
    betas=["mid-conversation-system-clear-at-2026-08-21"],
)
```